**Q: When I check whether my Claude skill kicks in, I should also test requests where it ought to stay out of the way, right?**

Yes. Anthropic's Complete Guide to Building Skills for Claude calls these triggering tests, and their goal is to ensure a skill loads at the right times. The skill should trigger on obvious tasks and on paraphrased requests, and it should not trigger on unrelated topics. The guide's sample suite, for a ProjectHub skill, splits queries into two lists:

```
Should trigger:
- "Help me set up a new ProjectHub workspace"
- "I need to create a project in ProjectHub"
- "Initialize a ProjectHub project for Q4 planning"

Should NOT trigger:
- "What's the weather in San Francisco?"
- "Help me write Python code"
- "Create a spreadsheet" (unless ProjectHub skill handles sheets)
```